# A conversation between two engineers about adopting strict tools

**Priya:** Our booking bot runs on `claude-opus-5-6` through the Claude API. What would `strict: true` on our tools buy us?

**Tomas:** It makes Claude's tool inputs follow the JSON Schema in `input_schema`, guaranteed when the stop reason is `tool_use`. There are two common uses. You either want one tool's parameters to match its schema exactly, or you're building a multistep agent and need dependable parameters across several tools.

**Priya:** We have both problems. Does it check anything beyond types? Our rooms hold four guests at most.

**Tomas:** The schema can narrow the values too. Define `guests` as `{"type": "integer", "enum": [1, 2, 3, 4]}` and only those integers fit. For `check_in` or `departure_date`, use `{"type": "string", "format": "date"}`.

**Priya:** We stream responses and show each parameter in the interface as it comes. Will that keep working?

**Tomas:** Sometimes the input does come one parameter at a time. Other times all of it lands when the call ends, so your code has to cope with either. The `tool_use` block, which carries the call, doesn't begin until its first input is ready.

**Priya:** And if the call dies halfway through?

**Tomas:** Then its block stays open, meaning no `content_block_stop` event arrives for it and the input is truncated. Don't run it. When you assemble your next request, leave that open block out as well.

**Priya:** So when do we actually execute a search?

**Tomas:** Only after the stream ends with `message_stop` and the stop reason is `tool_use`.